`name` and `description` are the two YAML frontmatter fields that make up Level 1 of an Agent Skill on Claude Platform. This metadata is always loaded, at startup, and costs roughly 100 tokens per Skill. A Skill is a directory of instructions and resources that Claude uses when relevant. The frontmatter of a custom PDF Skill looks like this:

```yaml
---
name: pdf-processing
description: Extract text and tables from PDF files, fill forms, merge documents. Use when working with PDF files or when the user mentions PDFs, forms, or document extraction.
---
```